**Q: If a customer's data processing agreement has data crossing borders, does the claude-for-legal DPA review do anything special about it?**

Yes. The `dpa-review` skill in the privacy-legal plugin of Anthropic's claude-for-legal repository has a specific instruction for this case. When a Data Processing Agreement (DPA) contemplates cross-border data transfers, the skill tells Claude to research the currently operative transfer mechanism requirements for each applicable corridor, meaning each pairing of an origin and a destination. The emphasis is on "currently operative": the skill asks for the requirements in force at the time of review, because adequacy decisions, versions of the Standard Contractual Clauses and required supplementary measures change. The instruction is conditional and applies only when the DPA contemplates such transfers.